**Q: I remember someone at Base44 likening Claude Fable 5 to a senior engineer. Did that happen, and what did he mean by it?**

It did. Yoav Orlev, Head of Product at the vibe-coding platform Base44, made the comparison in Anthropic's July 2026 customer story. His point was about how much direction each kind of engineer requires. A junior engineer needs every step specified and constant checking, while a senior engineer only has to be briefed on the goal and the why. Orlev said working with Claude Fable 5 was like working with the senior one. He also said it was the first model his team tested that could reason as if it had an understanding of how software is built.